Automatic compaction on the Claude API uses a threshold to stop a long agent loop from carrying its entire history forward. It is one of two features that manage the context lifecycle, which is how a conversation's accumulated content is handled over time. The other is context editing, whose job is to clear tool results that have gone stale. Both pay off only when a session runs long enough to need them.